**Q: I'm wiring up my own HTTP client for Claude Managed Agents on Amazon Bedrock. Which Anthropic-specific headers does the memory store update call take, and what values go in them?**

The beta Update a Memory Store endpoint, `POST /anthropic/v1/memory_stores/{memory_store_id}`, accepts two, and both are optional. `anthropic-version` is a string, and `anthropic-beta` is an array of `AnthropicBeta` values.

Anthropic's example request for this endpoint sets them like this:

```
anthropic-version: 2026-10-21
anthropic-beta: managed-agents-2026-04-01
```

That same example also sends `Content-Type: application/json` and an `x-amz-security-token` header, and it signs the request with AWS SigV4, so plan for request signing in your client alongside these two headers.